A university student on Claude's Free plan watches his roommate, who pays for Max, tap a key twice on her MacBook and get a Claude text box on top of her lecture notes. He assumes the trick comes with a paid subscription. It doesn't. The feature is quick entry in Claude Desktop, which opens Claude from any app on a Mac, and it is available to all Claude users: Free, Pro, Max, Ultra, Team and Enterprise plans.

What decides access is the computer, not the plan. He needs Claude Desktop installed and running on macOS 12 or later, or macOS 14 or later if he wants voice dictation. After enabling the chat shortcut, he can double-tap Option just as she does. Quick entry is currently macOS only, so a classmate on Windows can use Claude Desktop but without these features.